**Credentials for a reporting script**

Mei is a developer building an internal dashboard, and her script has to pull data about her organization's Claude use without a person copying figures from a screen. She asks the organization's owner where a credential for a tool like hers comes from, and whether it could alter anything.

In Claude for Government, the answer is the **Admin API keys** page of the organization admin portal. It creates and manages the keys that an organization's tools use with the Compliance API and the Analytics API. These keys are read-only.

Members with the standard User role are redirected away from the portal, so if Mei holds that role, someone with access, such as an Owner or Primary Owner, creates the key on that page. Her script then uses it with the Analytics API.